A team lead has the company write-up and the forecast spreadsheet finished, but the valuation is still open, and she wonders whether chart work can begin. Under the initiating-coverage skill in Anthropic's anthropics/financial-services repository, it cannot. Task 4 (Chart Generation) maps its 25 required charts to four data origins: 9 charts from Task 1 (Company Research), 8 from Task 2 (Financial Model), 6 from Task 3 (Valuation) and 2 from external sources such as Yahoo Finance or Bloomberg.

Creating all 25 therefore requires Tasks 1, 2 and 3 to be complete, plus access to external data. With Task 3 unfinished, six charts have no inputs. The skill's instruction is to stop, tell the user which tasks must be completed first, and neither create placeholder charts nor skip charts because of missing data.